**Q: Slack connector for claude.ai: which plans, and any prerequisites?**

It's offered on Team and Enterprise plans. There is one prerequisite on the Slack side: the Claude app in Slack has to be installed in your workspace before the connector is enabled. A Slack admin handles that installation.

The order therefore matters. Get the Claude app added to Slack first, and only then enable the Slack connector in claude.ai. Once the connector is on, Claude in claude.ai can search the workspace's channels, direct messages, and files when it answers your questions.